A homemade regular expression in a sports-statistics bot scans Claude's replies for anything that looks like a terminal command. It picks up stray prose and can't tie outputs back to requests.

The Claude API's bash tool (`bash_20250124`) makes scraping unnecessary, because each request arrives as a structured content block. With the Python SDK, the bot selects blocks by `type` and `name`:

```python
tool_results = []
for content in response.content:
    if content.type == "tool_use" and content.name == "bash":
        if content.input.get("restart"):
            bash_session.restart()
            result = "Bash session restarted"
        else:
            result = bash_session.execute_command(content.input.get("command"))
        tool_results.append(
            {"type": "tool_result", "tool_use_id": content.id, "content": result}
        )
```

`bash_session` is the application's own persistent shell. Every `tool_use` block gets exactly one `tool_result`, whose `tool_use_id` repeats the block's `id` and whose `content` carries the output. If a response holds several calls, the bot runs them in order in the same session and returns all results together in the next `user` message.